**Q: I'm new to this. With RingCentral Phone in Claude, can I just type an ordinary question and have it find things in my account?**

Yes. RingCentral Phone, a beta plugin on the Claude marketplace, is meant to be used through natural questions. Its listing gives three examples: "Who called me yesterday?", "Find my texts with Alex," and "Do I have any unread voicemails?" When you ask something along these lines, RingCentral Phone can retrieve the relevant information from your RingCentral account. The three examples map onto the plugin's tagline, "Calls, SMS, and voicemail": the first concerns call history, the second a text conversation with a named person, and the third voicemail you have not yet read.